A plugin for drafting grant reports is about to be retired at a small nonprofit. Its director, an Owner of the Claude Team organization, checked the usage list, saw a dash where a number should be, and concluded that the staff had ignored it.

That conclusion doesn't follow. The column she read is **Users (30d)**, shown on the **Inventory** tab of **Plugins & skills**, or on the **Plugins** page, in Claude's **Organization settings** for Team and Enterprise organizations. It gives the number of distinct people in the organization who used a plugin or skill in the last 30 days. A dash in that column means that there is no data for the item. It does not mean that nobody used it. The dash therefore tells the director nothing about whether the grant plugin has users, and it is no reason by itself to retire the plugin.